**Weird one: I pulled invoices from the Zoho Books connector for a busy month and only ten came back. Where did the rest go?**

You most likely got the default page size. The month-end-prep skill's Zoho Books reference, in Anthropic's small-business plugin, says the connector's `per_page` parameter defaults to 10, although it goes up to 200 on invoices. For that reason the skill tells Claude to set `per_page` explicitly on `list_invoices` and to page on `has_more_page`. Claude keeps requesting pages until `page_context.has_more_page` is false. Raising the page size does not replace paging, since the reference warns that "a single page is not the month."